Having read that Anthropic guards against hostile on-screen text, the developer of a ski resort's trail-report bot on `claude-opus-5-6` proposes deleting the container setup and the domain list to simplify deployment.

For the computer use tool on Claude Platform, Anthropic provides two defenses against prompt injection, meaning commands embedded in webpages or images that try to redirect the model. First, the model is trained to resist such injections. Second, classifiers automatically scan what the tool returns, such as screenshots. When they flag a potential injection, they steer the model to check whether the instruction really came from the developer before acting on it.

Neither defense replaces the developer's own precautions, which remain important with the classifiers in place. The bot on `claude-opus-5-6` should keep its dedicated minimal-privilege container, its allowlist of domains and human confirmation of consequential decisions, and stay away from sensitive data such as logins.